**Q: Two shell questions about Claude Code. Do `sed` edits show a diff? And is piping a file in dependable?**

Claude Code 2.1.0 (January 7, 2026) touched both. It improved `sed` in-place edit commands, the ones that modify a file directly, so that they rendered as file edits with a diff preview showing the change. The same release improved reliability for piped input, where another command's output is fed to Claude Code, as in this example:

```bash
cat refactor.md | claude
```

Here the contents of `refactor.md` become the input to `claude`. If piped input gave you trouble on an earlier version, retry it on 2.1.0 or later.